The JSON output of `recalc.py`, the recalculation script in the xlsx skill of the excel-demo in anthropics/claude-agent-sdk-demos, has four fields. `status` is "success" or "errors_found", `total_errors` counts the errors, `total_formulas` counts the formulas in the file, and `error_summary` appears only when errors are found. The skill illustrates the shape like this:

```json
{
  "status": "success",           // or "errors_found"
  "total_errors": 0,              // Total error count
  "total_formulas": 42,           // Number of formulas in file
  "error_summary": {              // Only present if errors found
    "#REF!": {
      "count": 2,
      "locations": ["Sheet1!B5", "Sheet1!C10"]
    }
  }
}
```

When `status` is `errors_found`, Claude is told to check `error_summary`, fix the errors and recalculate again.